Two things go wrong when a developer at a car rental comparison site ports his spending report to Claude Models on Google Cloud (Anthropic managed). The half of the script that fetches money figures has nothing to call, and the reporting job's identity isn't allowed to read even the consumption numbers.

The first problem comes from the older interface. Of the legacy Usage and Cost API, this platform supports the usage endpoint only. For usage and cost reporting, the Usage and Cost Analytics API (beta) is available.

The second problem is the role. Among the three predefined IAM roles, `roles/claude.admin` alone allows usage and cost calls, so he grants it to the job's identity. He also checks the address: usage and cost endpoints use the base URL without the workspace, and they authenticate with Google Cloud credentials.